The unified HIPAA configuration, a Claude Enterprise organization setting, does not switch on Claude Code cloud sessions, cloud scheduled tasks, or Remote Control when it is applied. Two conditions must both hold before the organization's Business Associate Agreement (BAA) with Anthropic covers any of these three features: the unified HIPAA configuration has been applied, and an Owner has that feature turned on.